A design reviewer notices that the viewing frame no longer fits after the presenter jumps from a wide browser tab to a narrow window. The developer of the review tool, which runs on the Zoom Video SDK for Web, wants to detect both the jump and the new size.

Two events cover these cases. `share-content-change` fires when the sharer switches window or tab, and its payload is `{ userId }`. `share-content-dimension-change` fires when the share resolution changes, and its payload is `{ width, height, type }`.

```javascript
client.on('share-content-change', (payload) => {
  console.log('Share content changed for user:', payload.userId);
});

client.on('share-content-dimension-change', (payload) => {
  console.log('Share dimension:', payload.width, 'x', payload.height);
  // Resize container if needed
});
```

The first event tells whose content changed. The second supplies the width and height, so its handler is where the container gets resized.